**What belongs in `ANTHROPIC_API_KEY` when the Managed Agents server is mine?**

*The variable is called `ANTHROPIC_API_KEY`, so I figured the value is the Claude API key I use for everything else. I'm on the quickstart stack for self-hosted Claude Managed Agents.*

The variable name is the familiar one, but the value is different. A self-hosted Claude Managed Agents server authenticates requests with its own server API key instead of a Claude API key.

On the quickstart stack, that key is stored in the `.env` file as `CMA_SERVER__API_KEY` (with two underscores after `SERVER`). Run this from the directory that holds `.env`:

```bash
export ANTHROPIC_API_KEY=$(grep '^CMA_SERVER__API_KEY=' .env | cut -d= -f2)
```

The official SDK and the `ant` CLI both pick up the key from `ANTHROPIC_API_KEY`. Don't run Claude Code or `docker compose` in that terminal, because they read the same variable.